**Which CloudFormation stack holds Anthropic's roles for our EFS bucket, and can I just redeploy it if we change our minds?**

The name is in the deploy command you ran at setup: `anthropic-storage-<RoleDigest>`, or `anthropic-storage-<organization ID>` if your setup uses fixed role names. Deleting that stack removes Anthropic's access to your customer-owned Amazon S3 bucket for Enterprise Frontier Safeguards (EFS, in beta). The bucket and its key both survive the deletion.

Redeploying won't reverse it. Deploying the template again doesn't restore Anthropic's access, so contact your Anthropic account team before you select that bucket for a workspace again. Delete the stack only as the final step, after the bucket is detached from every workspace and the delete of its External Storage, Anthropic's record of the bucket, has finished.